The quickest-looking fix for a Claude API call that uses another organization's key in a `limited` cloud sandbox is to paste in a credential of your own. In Claude Managed Agents (beta), that swap leaves the call outside the agent's approvals, budget, and tool settings. Move the call instead, for example to a narrow custom tool that your application runs and whose input it checks. The credential to avoid is a session-organization API key or access token. Such keys already in the sandbox should be removed as well, and their leftover calls relocated.